A data loss prevention scanner polls hourly for newly started Claude Code conversations and keeps missing fresh messages in conversations that began days ago. Its workaround, re-downloading everything, is slow. The cause is filtering on when a session began instead of when it was last used.

The Compliance API local session list for Claude Enterprise accepts `updated_at.gte`. It returns sessions whose last inference call (a Claude API call made by the client) is at or after the given time, which suits polling for activity since a previous pass:

```bash
curl -sS -G "https://api.anthropic.com/v1/compliance/apps/sessions/local" \
  -H "x-api-key: $ANTHROPIC_COMPLIANCE_ACCESS_KEY" \
  -H "anthropic-version: 2026-10-21" \
  --data-urlencode "updated_at.gte=2026-07-09T14:00:00Z"
```

The filter combines with the `created_at` filters. It leaves ordering and pagination unchanged, so results still arrive newest first by `created_at`, not by latest activity.